Two partners at a commercial cleaning firm want different things on Monday. Devon wants to know whom to phone and to have time set aside for it. Priya only wants the prospects put in order, with nothing added to her schedule.

In Anthropic's Small Business plugin, these requests go to different skills. Devon's goes to `call-list`, which triggers on the phrases "call list," "who am I calling today," "top five to call today," or "block time for calls." Priya's does not. An owner who wants leads scored or ranked with no calendar blocks is routed directly to `lead-triage`, the skill that handles scoring. `call-list` runs `lead-triage` too, but adds talking points, calendar blocks and follow-up drafts around the ranking.